# Worked example: drafting report sections for a trial forecast

The Clinical Trial Forecast skill in Anthropic's anthropics/life-sciences repository uses the prompt `forecast_scope.md` to have Claude write project.json, in place of a hand-written project configuration. Later steps learn about the trial, indication, report and model from this file, so its `report` field shapes the research that follows.

Suppose a request names a registered phase 3 trial but no audience or decision. Claude sets `audience` to "drug-development decision makers and clinical-development specialists" and writes, as `decision`, what an investor or sponsor would decide on the forecast. It then adds `goal`, `scope_note` and `flip_criteria`, which states what evidence would change the forecast materially.

Next come `sections`. The prompt asks for 4-7, each with a snake_case `id`, a `title` and a `question`. They are the questions the model's parameters rest on, written so that the research loop can fill them. According to the prompt, five are typical:

1. What is the control-arm response under this design and population?
2. How much of the earlier-phase effect will carry into this trial, judged from precedent pairs in the class and indication?
3. How is the trial designed, analysed and powered?
4. Which safety, tolerability and operational risks could end it?
5. What is the bar for success, regulatory and clinical?

The first could be written as follows, with illustrative values:

```json
{
  "id": "control_arm_response",
  "title": "Control-arm response",
  "question": "What is the control-arm response under this design and population?"
}
```

Claude adapts the list to the trial at hand and adds no section that the model would not use.